**Describing a deliverable instead of sending a plain message**

Some jobs are best handed to an agent as a target with criteria attached, such as a discounted cash flow (DCF) spreadsheet that must satisfy a checklist. Claude Managed Agents (beta) has an event for that case, combining a `description` of the target, a required `rubric` and a `max_iterations` count:

```json
{"type": "user.define_outcome", "description": "Build a DCF model for Costco in .xlsx", "rubric": {"type": "file", "file_id": "file_01..."}, "max_iterations": 5}
```

The event type is `user.define_outcome`, one of only two types, along with `user.message`, accepted in `initial_events` at session creation.